On Tuesday night at home, a trimmed prompt made a sailing-briefing app's Claude API replies start much sooner. On Wednesday afternoon at the marina office, the gain looked smaller. The developer wonders which result was wrong and what figure to put in the release plan.

Both may be accurate. How many seconds a latency change saves depends on the model, the workload, traffic load, time of day and the network, and at least two of those differed between the runs. An expectation for a lever, such as fewer uncached input tokens lowering time to first token, gives the direction of the effect and says nothing about its size.

The size comes from timing the change on the app's own workload. Without such figures, the plan can rank changes as largest, medium or small, and every change still goes through the eval.